Before recommending an add-on to a client who sells prints online, a freelance web designer named Tomas wants to see everything it can touch in the client's Squarespace shop when used from Claude.

The Squarespace plugin for Claude lists 16 tools in total, covering domains, products, orders and contacts:

- Domains (2): `squarespace_search_domains`, `squarespace_generate_domain_names`
- Products (6): `squarespace_create_physical_product`, `squarespace_create_service_product`, `squarespace_create_gift_card_product`, `squarespace_get_product`, `squarespace_query_products`, `squarespace_update_product`
- Orders (2): `squarespace_get_order`, `squarespace_query_orders`
- Contacts (4): `squarespace_create_contact`, `squarespace_get_contact`, `squarespace_query_contacts`, `squarespace_update_contact`

The remaining two are `account_websites_list` and `squarespace_list_store_pages`. Of all 16, `account_websites_list` is the only one whose name doesn't begin with `squarespace_`. Tomas can show his client the full list on the plugin's page in the Claude marketplace, at claude.com/marketplace/plugins/squarespace.